Is there a beta header to add before a Claude Messages API application can report a slow tool call as still running and deliver its result afterward? No header exists specifically for that purpose. The application declares the wait tool in `tools` and sets `status: "running"` on the first `tool_result` for the call. The feature in question is async tools, and it needs no beta header of its own.